Deleting a domain entry from a Claude Tag Bundle removes one allow or block rule for Claude's network requests. What happens to the hosts it named isn't settled by the deletion alone. Three things decide from then on: the domain entries that remain, the credentials, and the environment, which is the sandbox that Claude works in. Deletion is part of the Claude Tag API, which is in beta and offered only to Claude Enterprise organizations.